"Where in my loop does the shortening happen?" asked Wen, whose AI agent works through a museum's catalog records for hours at a time. Her loop sends a request to the Claude API, runs tools, appends the results and repeats. She wants the agent to finish without outgrowing Claude's context window.

Server-side compaction, a beta feature turned on with the header `compact-2026-09-04`, replaces older messages with a summary that Claude writes. Wen's own code drives it in three steps:

1. After each response, check the size of the conversation.
2. When the conversation gets close to the context window, ask Claude for a summary with one extra request that carries `compaction={"type": "summarize"}`.
3. Put the summary in place of the old messages and continue the task.

She needs to ask while room remains, because Claude has to read the whole conversation to summarize it.